A growth consultant works in Claude Code every day but has no wish to memorize the flags of an ad-generation tool. He would rather describe what he wants in a sentence.

Once the QuickDesign skill is installed in Claude Code, he can. The skill is a bundle of instructions shipped with the `@quickdesign/cli` npm package and installed with `quickdesign init`. Requests such as "generate a UGC ad for this product page" or "analyze Kizik's recent ads" route through the skill, which calls `quickdesign …` commands on his behalf. UGC here means user-generated-content style, one of the CLI's video providers. The condition is the install: `init` does not run automatically after `npm install`, and Claude Code picks the skill up on the next session.